# Failure catalog: memory stores on self-hosted workers

This catalog covers Claude Managed Agents (beta) sessions that attach memory stores and run in self-hosted sandboxes. The worker is the process that downloads stores to `/mnt/memory/` and syncs changes back.

| Condition | Outcome |
| --- | --- |
| Memory support is on, and the work item has no `secret` (`Secret` in C# and Go) | The work item fails. It does not continue without memory. |
| The sync interval on `EnvironmentWorker` is `None` (Python), `null` (TypeScript) or `-1` (Go) | Memory support is off. Stores are neither downloaded nor synced, yet the session runs and its system prompt still describes them. |
| A second session needs a store already mounted on the same filesystem | It cannot mount the store at the same time, because both need one path. |
| A shell command writes under `/mnt/memory/` outside any store directory | The files never reach a store. The worker's file tools would have refused the write. |
| `.anthropic-memory-store` is deleted or altered and the directory still holds files | The directory is not synced and is not removed when the worker finishes with the session. |
| The final sync needs more than 60 seconds | Changes not uploaded by then are lost. |

**Prevention.** Forward the work item's secret if your own code launches the worker. Reserve the disabling values for workers whose sessions attach no stores. Run one sandbox per session so that each gets a private filesystem, which still allows many sandboxes per host. Keep the marker file intact, since it links the directory to its store. Expect the final sync when the session ends or after the idle limit, a configurable value that defaults to 60 seconds.